**Q: One work order shows up three times in our production export. The morning pulse will report that as three duplicates, won't it?**

Not necessarily. The morning-plant-pulse skill in Claude for Manufacturing counts a duplicate key by the rows that collide at the tab's grain, which is work order, shift and production day, and takes that count from the query. In the skill's own example, WO-88201 has three rows. Two of them, with 509 and 480 good, are both at 07:00 and form the duplicate. The row with 95 on the 23:00 shift is its own shift and isn't part of it. The report states both numbers, the total rows and the colliding rows, and the figures block shows the filter.